A freelance translator named Tomás meets one agency on Zoom, another on Microsoft Teams and a publisher on Google Meet. Whenever he wants help from Claude with something said on a call, he selects a block of transcript, copies it and pastes it into the conversation. He wonders whether the calls can be reached without that step, whichever service hosted them.

Connecting Read AI, an AI meeting notetaker listed in the Claude marketplace, removes the manual transfer. With the connection in place, a user can search meetings, retrieve them and work with them in Claude, with no copy-paste required. The supported meetings come from Zoom, Microsoft Teams, Google Meet and video conference platforms, which covers all three of Tomás's clients. He connects by choosing "Add to Claude" on the Read AI listing, and he needs a Read AI account.